"Did someone remove the option?" writes a support engineer at an aquarium-supply shop. She is setting up a deployment in the Console for a water-chemistry agent that should keep notes on customers' tanks, and the agent's tools run on the shop's own server.

Nothing is broken. For Claude Managed Agents (beta) deployments that target a `self_hosted` environment, the Console deployment form doesn't offer memory stores, the Anthropic-hosted stores that are copied into the sandbox and synced back. She has to attach the `memory_store` resource through the API or an SDK instead. It is the only resource type such a deployment accepts. For the store to reach the sandbox, the worker must be the Python, TypeScript or Go `EnvironmentWorker`, and the platform can't be Claude Platform on AWS or Claude Models on Google Cloud (Anthropic managed).